Every afternoon Yuki has Claude Code ship her web app to staging, and she is tired of restating her intent after each policy block. She wants the deploy accepted from now on.

In auto mode, a classifier checks tool calls in place of routine permission prompts, and an `autoMode.allow` entry describes a routine action that it should let through. The entry belongs in settings that the classifier reads, usually `~/.claude/settings.json`:

```json
{
  "autoMode": {
    "allow": [
      "$defaults",
      "Deploying `my-app` to staging is allowed"
    ]
  }
}
```

The `"$defaults"` item matters: including it in the `allow` list keeps the built-in rules alongside her own. Yuki should add the entry even if her project's `CLAUDE.md` or auto memory already allows the deploy, since the classifier might not count those as approval. With the entry saved, she asks Claude to retry.